**My prep course's pace just doesn't work with my week. If I pick "replace" in the claude-for-legal study-plan skill, am I right that it plans everything and I stop following the course calendar?**

Yes, that's what replace mode means. The study-plan skill in Anthropic's claude-for-legal Law Student plugin offers students on a commercial prep course two options, supplement or replace. Under replace, you drop the prep-course calendar, and the skill names pacing that doesn't work for your life as one possible reason for doing so. The skill then builds the whole plan itself, covering subjects, hours, phases and schedule. Supplement is the other choice, where the course remains primary and the plan only layers extra practice on top of it.